**My federation rule has `subject_prefix` set to `repo:Acme-Corp/*` and the token's `sub` starts with `repo:acme-corp/`. Close enough for Anthropic's Workload Identity Federation?**

No, `subject_prefix` is case-sensitive, so that token is denied. A JWT can pass verification and still fail the exchange with `401 authentication_error` when its claims don't satisfy the rule's `match` block, the set of matchers that decides which tokens the rule accepts.

Decode the JWT and compare each claim against the rule:

```bash
jq -rR 'split(".")[1] | gsub("-";"+") | gsub("_";"/") | @base64d | fromjson' <<< "$JWT"
```

Look at `audience` too. It requires an exact match: when `aud` is an array, one element has to equal the rule's `audience` string exactly. The JWT must satisfy every matcher that the rule populates.